On Claude in Amazon Bedrock, on Claude Models on Google Cloud (Google managed), and on the Claude API, a developer could place a system message in the middle of a conversation without adding a beta header, according to a release note of July 15, 2026. That note corrected prior availability statements and applied to Claude Opus 4.8, Claude Mythos 5, and Claude Fable 5. The feature is called mid-conversation system messages.